The `/context` command in Claude Code gained actionable suggestions in version 2.1.74. With that addition, the command identifies three kinds of issue: context-heavy tools, memory bloat, and capacity warnings. Along with what it finds, it offers specific optimization tips.

```
/context
```

Claude Code is Anthropic's agentic coding tool for the terminal.